One certificate on a wholesale florist's Claude Enterprise MCP tunnel matches nothing on the engineer's list, and the Owner is about to revoke it. The engineer recalls starting a certificate authority (CA) replacement, going back to the old CA, and never writing down the new fingerprint.

An unrecorded CA, old or new, accounts for one certificate in the comparison only if all three conditions hold:

1. A case applies in which a proxy may serve a CA that the fingerprint command doesn't print, such as a failed or unfinished replacement, a lost CA, or a return to the old CA.
2. A running proxy might still serve that CA.
3. No record of its fingerprint exists.

If all three are true, the Owner revokes no certificate on the tunnel, contacts the Anthropic account team, and still checks the tokens.